Hye-jin switched off automatic updating for Claude Desktop across her engineering firm's Enterprise plan organization, yet a group of managed laptops ignores the change. Years of IT setup left device policies on those machines.

She used the "Auto-updates" control in Organization settings > Capabilities (beta, Claude Desktop 4.29.0 or later). All Claude Desktop controls in Organization settings yield to local policy: if a policy on a computer sets the matching key, the policy wins on that computer, even if it's less strict. For "Auto-updates," `autoUpdaterEnforcementHours` counts as a matching key too. That key sets the hours before Claude is forcefully restarted to apply a prepared update. A laptop with that key set therefore follows its policy. Hye-jin should check those laptops for `autoUpdaterEnforcementHours` as well as `disableAutoUpdates`.